Claude Code self-hosted environments offer network access as one of their benefits. Because each session runs inside the organization's own network, it can reach internal services, databases and registries, and none of these has to be exposed to the public internet. Anthropic listed this among the key reasons organizations in its preview program adopted the feature.